A developer deciding where to run an Anthropic model may already work with Google Cloud, Microsoft, or AWS. For Google Cloud, there are Claude Models on Google Cloud (Google managed) and Claude Models on Google Cloud (Anthropic managed). For Microsoft, there is Microsoft Foundry. For AWS, the choices are Claude Platform on AWS and Amazon Bedrock (bedrock-runtime). Together with the Claude API, these make up the six platforms on which Claude Fable 5.2 is available.